**I revoked the setup token on our Claude Enterprise MCP tunnel. That cancels any CA it was used to add, right?**

It doesn't. On a Claude Enterprise MCP tunnel, a certificate authority (CA) stays trusted after you revoke the token that added it. The trust ends only when an Owner revokes the CA itself. Revoking the token and revoking the CA are two separate actions, and the first does not trigger the second. Suppose someone used leaked tokens to add their own CA: you could revoke those tokens and the CA would remain trusted on the tunnel. Review **Certificates** on the tunnel's page and bring any entry that nobody recognizes to an Owner.